`builtinToolPolicy` is a managed-configuration key for Claude Desktop on third-party (3P) deployments, available since 1.8089.0. It is an object of name → value that sets approval per built-in tool or per rule, such as `Bash(curl *)`. Entries follow the tool names, rules and limits of `disabledBuiltinTools`. The value `ask`, shown as "Always ask", makes each matching call need the user's approval, and it turns off users' saved "always allow" choices for that tool. Blocking a tool is the job of `disabledBuiltinTools`.

```json
{ "builtinToolPolicy": { "Bash": "ask" } }
```